Five seconds is the suggested starting length for each microphone audio chunk, with anything from 5 to 10 seconds acceptable and 2 to 3 chunk requests in flight at a time. These values are the recommended starting cadence that the Zoom plugin's `scribe` skill for Claude gives for pseudo-streaming, the fallback demo pattern that repeatedly uploads short browser recordings to Zoom AI Services Scribe.